An `assistant` message appended by the harness can supply a file read in a Claude conversation. After the next user message, add one containing a `tool_use` block for a declared file-reading tool, and directly follow it with a `user` message whose `tool_result` has the matching `tool_use_id`:

```
user:      next user message
assistant: tool_use     id = A
user:      tool_result  tool_use_id = A  (file text)
```

Both messages remain in the history. For every new version of the file, append a further pair with a new `id`.